**Forgot to tag Claude Tag in a question**

Say you post a question in a Slack channel, notice you left Claude out, and fix the text so that it now shows the mention. Claude Tag stays silent, since edits don't prompt it to respond. What works is a fresh message: remove the original, then post the question again with `@Claude` included when you send it.